**Q: Our OAuth provider is on the public internet, so I figured it never needs a route in our Claude Enterprise MCP tunnel. Right?**

Not always. For OAuth sign-in through an MCP tunnel, the authorization server (the server that handles sign-in for your MCP servers) needs a route of its own in two cases:

1. It is inside your network.
2. Its source-IP allowlist blocks Anthropic.

A public provider that accepts only your corporate addresses falls under the second case. On Docker Compose, add it like any other route: a name and URL under `routes` in `config/mcp-proxy.yaml`, and the same name under `servers` in `config/tunnel-client.yaml`. The URL takes the form `scheme://host:port` with no path, and `upstream.allowed_ips` should cover the server's address.